Greta works for one division of a Claude Enterprise media group and holds an Admin API key with the `read:plugins` scope. She tried to see how a sister division assigns an add-on by adding that division's ID to her request, and received a 404.

On List Plugin Installation Settings (`GET /v1/organizations/plugins/{plugin_id}/installation_settings`), reading another organization through the `organization_id` query parameter is reserved for a `read:org_audit` or `read:compliance_org_data` key created for all of a parent organization's linked organizations. Any other key, including Greta's, may pass only the ID of its own organization, and naming a different one returns 404.

The parameter becomes mandatory in one case: a key that has no organization of its own must send `organization_id` on every request. Greta's key belongs to her division, so she can pass that division's ID or omit the parameter.